**Q: Any reported numbers on time saved with Amazon Q in Connect?**

Anthropic's case study on Amazon Q in Connect gives one: businesses like Orbit have reported 10-15% time savings on every customer contact through AI-assisted support. Amazon Q in Connect is the customer service assistant that Amazon Connect powers with Claude. The figure comes from what those businesses reported, and it applies per customer contact. It also sits beside a different result in the same case study. Jack Hutton, a product manager for the assistant, described one customer pilot in which average handle time increased, because agents could now solve hard contacts that they would normally have transferred away.